**Which server tools can supply fetchable URLs**

Among server tools, just two produce results that can add to the URLs the Claude API web fetch tool may fetch: `web_search` and `web_fetch`. Results from any other server tool never contribute. A request to the beta Messages endpoint chooses between these two, keeps both or drops both through the `server_tool_results` key of `url_sources`. The example keeps search results alone.

```json
"url_sources": {
  "server_tool_results": {
    "type": "only",
    "tools": [{"type": "tool_reference", "name": "web_search"}]
  }
}
```